**Q: I'd like to prototype against the Safety Cases API in our test organization first, or else reuse last year's admin key. Will either work?**

Neither will. On Claude Platform, a Console Admin API key gets access to the beta Safety Cases API only if you create it while the API is available to your organization. A key that predates that availability never gains the access, so waiting doesn't help. Keys that belong to a test organization don't get the access either.

What you need is a fresh Console Admin API key, created by an organization admin, in an organization where the Safety Cases API is currently available and the Compliance API is turned on.